**`claude doctor`**

`claude doctor` is a shell command that checks a Claude Code installation and its configuration in more detail than `claude --version` does:

```bash
claude doctor
```

It prints read-only installation and settings diagnostics and does not start a session. The output includes install health, settings-file validation errors, and any warnings with suggested fixes. It also shows the result of the last update attempt that Claude Code recorded.